**I've just started with Anthropic's PDF Viewer plugin and I'm a bit lost. What commands does it give me, and which one do I use to simply get a document on screen?**

Use `/pdf-viewer:open`, which opens a PDF in the plugin's interactive viewer. The PDF Viewer plugin, from Anthropic's anthropics/knowledge-work-plugins repository, provides four slash commands in total:

```
/pdf-viewer:open
/pdf-viewer:annotate
/pdf-viewer:fill-form
/pdf-viewer:sign
```

The other three cover markup, forms and signatures. `/pdf-viewer:annotate` walks through the document and proposes and applies markup for you to review together with Claude, `/pdf-viewer:fill-form` fills form fields interactively, and `/pdf-viewer:sign` places a signature or initials image on the page.